Which route brings URL retrieval to Claude depends on the platform. Two routes are listed on the Claude API, Claude Platform on AWS, and Claude Models on Google Cloud (Anthropic managed): a tool entry in a Messages API request, or the Managed Agents toolset. Microsoft Foundry has no Managed Agents listing for this capability under either Anthropic or Azure hosting. A Foundry developer therefore adds the web fetch tool, `web_fetch`, to the `tools` of a Messages API request, using `web_fetch_20250910` if Azure hosts the deployment.